**Q: With `excludeDynamicSections` on, does all the auto-memory content get pulled out of the system prompt? I care because I want as much of that prompt as possible to stay cacheable.**

Only part of it moves. Version 0.2.119 of the Claude Agent SDK for TypeScript changed `excludeDynamicSections` to keep the static auto-memory instructions in the cacheable system-prompt block.

Two things are relocated to the first user message: the per-user memory directory path and the per-machine environment values. Those are the pieces that depend on the user or the machine. The static auto-memory instructions remain in the block of the system prompt that can be cached.